Copying one stage of a walkthrough into an empty file and running it alone is possible when every stage is self-contained. Anthropic's calendar-management walkthrough for the Claude API is arranged that way. It has five stages, called rings, and each introduces one new idea. A reader starts at a lone hardcoded call to `create_calendar_event` and finishes with the SDK tool runner, the helper that runs the tool-calling loop automatically. The walkthrough is titled "Build a tool-using agent".